**Q: What kinds of apps does the Zoom plugin's Rivet skill sketch out?**

The rivet-sdk skill, part of the partner-built Zoom plugin in the anthropics/knowledge-work-plugins repository, describes five high-level scenarios for building with Rivet:

1. A Team Chat standup bot with channel intelligence.
2. An ISV admin automation service.
3. Video SDK API operations with a recording workflow.
4. An AWS Lambda event receiver deployment.
5. A multi-tenant event router.

Each scenario lists the Rivet modules involved, a short numbered flow, and two risks to watch for. The first three also name an auth model. The Zoom plugin itself is a Claude plugin for planning, building, and debugging Zoom integrations.